Deleting recording files across a whole Zoom account has its own Granular OAuth scope, `recording:delete:recording_file:admin`. Creating invite links for the account likewise has one, `meeting:write:invite_links:admin`. The Zoom plugin in Anthropic's knowledge-work-plugins repository uses these two strings in its OAuth skill to illustrate Granular scopes, the newer Zoom scope type that names the specific data type (here `recording_file` or `invite_links`) inside the scope.